While reviewing an agent's config, a finance analyst notices a setting with the value `"us"` and asks what it changes and what it costs.

The setting is `inference_geo` in Claude Managed Agents. It pins where model inference runs for that agent's sessions; it does not move where data is stored or where the sandbox runs. `"us"` is priced at 1.1×, and leaving it unset uses the workspace's default geo. It works on Claude 4.6 and later models only, and older ones return a 400.

```json
{"id":"claude-opus-5-5", "inference_geo":"us"}
```

Two more rules apply. The value must be allowed by the workspace's `allowed_inference_geos`, and in a multiagent roster every pin must match or all be unset. It can also be set for one session through a `model` override on `agent_with_overrides`.